Permanent, and it disables some features: those are the two consequences of attaching an encryption key from your own key management service to a Claude workspace. Skip that step and Anthropic still encrypts the data, using an Anthropic-managed key. In the terms of Enterprise Frontier Safeguards (EFS), currently in beta, the key you supply yourself is a customer-managed key, or CMEK.